A home automation assistant lists tools such as light switches from a local Model Context Protocol (MCP) server. Its Python developer rewrites every tool definition by hand before Claude can use it.

The Anthropic SDK's client-side MCP helper `async_mcp_tool(tool, mcp_client)` converts one MCP tool to a Claude API tool for the beta tool runner, which handles tool execution automatically. With an `AsyncAnthropic` client and an initialized MCP session, the code is:

```python
tools_result = await mcp_client.list_tools()
runner = client.beta.messages.tool_runner(
    model="claude-opus-5-6",
    max_tokens=1024,
    messages=[{"role": "user", "content": "Dim the hallway lights."}],
    tools=[async_mcp_tool(tool, mcp_client) for tool in tools_result.tools],
)
final_message = await runner.until_done()
```

Other SDK languages have equivalents:

- TypeScript: `mcpTools(tools, mcpClient)`
- C#: `BetaMcp.ListToolsAsync(mcpClient)`
- Go: `mcp.NewBetaTools(tools, session)`
- Java: `BetaMcp.mcpTools(tools, mcpClient)`
- PHP: `BetaMcp::tools($tools, $mcp)`
- Ruby: `Anthropic::Mcp.tools(tools, mcp_client)`